**Q: I figured I'd flip `system_message_supported` to true on our self-hosted Managed Agents server, see whether it works, and flip it back if not. Harmless experiment?**

No, reverting doesn't repair sessions that were affected. In a `models.settings` entry on a self-hosted Claude Managed Agents server, `system_message_supported` decides whether sessions on that model accept `system.message` events.

Suppose you enable it and your inference provider refuses a message with the `system` role on that model. Any session that received such an event then fails on every later turn, and it keeps failing after you set the field back to `false`.

Confirm first that the provider accepts a `system` role message on that specific model, and set `true` only once you have.